**New to the Anthropic Python SDK. What do I import for federated auth, and how do I print Claude's reply afterwards?**

Import three names from `anthropic`: `Anthropic`, `WorkloadIdentityCredentials` and `IdentityTokenFile`. For Workload Identity Federation they nest. `IdentityTokenFile` points at the file holding your identity provider's JWT and is passed as `identity_token_provider` to `WorkloadIdentityCredentials`, which in turn is the client's `credentials` argument.

```python
from anthropic import Anthropic, WorkloadIdentityCredentials, IdentityTokenFile

client = Anthropic(
    credentials=WorkloadIdentityCredentials(
        identity_token_provider=IdentityTokenFile(
            "/var/run/secrets/anthropic.com/token"
        ),
        federation_rule_id="fdrl_...",
        organization_id="00000000-0000-0000-0000-000000000000",
        service_account_id="svac_...",
        workspace_id="wrkspc_...",
    ),
)

message = client.messages.create(
    model="claude-opus-5-6",
    max_tokens=1024,
    messages=[{"role": "user", "content": "Hello, Claude"}],
)
print(next(block.text for block in message.content if block.type == "text"))
```

The last line walks `message.content` and prints the text of the first block whose `type` is `"text"`.